A tabletop role-playing campaign generator runs three helpers: one for maps, one for monsters, one for plot. The monster helper tends to ramble, and the developer hopes to give each helper a third of the spending allowance.

Claude Managed Agents (beta) offers no per-thread caps. A multiagent session has one session budget, and all threads (each agent's separate event stream) draw on it. Heavy use by the monster helper leaves less for the other two.

As the cap is reached, threads pause independently. Each emits `session.thread_status_idle` with `stop_reason: budget_reached`, and they need not do so together: the map thread can already be paused while the plot thread finishes its in-flight request. The app shouldn't read the first pause as the whole session stopping, since `session.status` stays `running` while any thread is `running`.